Prime contractor subcontracting pages are a federal contracting channel named in the grant-rfp-writer skill of Anthropic's Small Business plugin. The skill's opportunity-sources reference explains that large primes carry small-business subcontracting obligations and publish opportunities. It describes these pages as consistently under-worked by small businesses, and says they often give a better win rate than bidding as the prime contractor.